The Prior Authorization Review skill, a Claude Code skill in the anthropics/healthcare repository, has a fallback behavior for notification letters. It first searches its templates folder for a custom template. If none is found, the skill still generates the letter, basing it on the decision type (approval, denial or pend) and the data that is available.